**What's the URL for Message Batches on Google Cloud when it's the Anthropic managed setup? I tried guessing a regional endpoint.**

The example uses the `global` location rather than a region. For Google Cloud (Anthropic managed), create a Message Batch by sending a POST request to:

```
https://claude.googleapis.com/v1/projects/$ANTHROPIC_GOOGLE_CLOUD_PROJECT/locations/global/workspaces/$ANTHROPIC_GOOGLE_CLOUD_WORKSPACE_ID/invoke/v1/messages/batches
```

Three details live in the path itself. Your Google Cloud project follows `/projects/`, the location is `global`, and your workspace ID follows `/workspaces/`. After `/invoke` comes the usual batches path, `/v1/messages/batches`. Because the URL already names the workspace, this example sends no `anthropic-workspace-id` header, unlike the Claude Platform on AWS example, which does.